**I keep hearing that Claude was "trained with RLHF." What does that stand for, and what was it for?**

RLHF is short for reinforcement learning from human feedback. It is a training technique applied to a language model that has already been pretrained, and its goal is to make the model's behavior line up with what humans prefer. In practice that can mean getting better at following instructions or acting more like a chatbot. Anthropic used RLHF on Claude to make it a more helpful assistant. The technique is not unique to Claude, and Anthropic's paper on the subject gives more detail: https://arxiv.org/abs/2204.05862.